As the redesigned Inspector V2 is built, the Model Context Protocol (MCP) Inspector currently on `main` is due to be deprecated and moved off that branch. The Inspector V2 Working Group has this task in scope, and its charter of 2026-04-11 gave the move the status Planning. The branch set to receive the existing Inspector is a maintenance branch named `v1.x`.